Before approving a budget line, a chief financial officer asks a blunt question: are companies that spend money on autonomous AI systems getting anything back they can measure? The 2026 State of AI Agents Report speaks to this directly. Anthropic and the research firm Material surveyed over 500 technical leaders across industries and company sizes, and 80% of organizations reported that their AI agent investments were already delivering measurable economic returns. Anthropic introduced the figure with "perhaps most notably" in its article of December 9, 2025. The officer should read it as what organizations themselves reported in the survey, at the time it was taken.